**Code review: scoring judge output from a RAG evaluation (Python)**

This function scores one question in an end-to-end test of a retrieval augmented generation (RAG) pipeline. It is modeled on the Claude Cookbook RAG guide of July 2, 2024, whose recorded run used Claude 3.5 Sonnet as a judge that compared each Generated Answer with a Correct Answer.

```python
def score(generated, correct, judge_reply):
    if generated.strip() != correct.strip():
        return False
    return "true" in judge_reply
```

**Comment 1: remove the exact-match check.** It rejects answers that the judge typically accepted. In the recorded run, Claude 3.5 Sonnet tolerated new wording, new formatting, extra detail that raised no conflict, and a missing supplementary point. What generally mattered was that nothing contradicted the reference and nothing critical was absent. One question asked about speed, and both texts named Claude 3 Haiku as having the fastest comparative latency of that era. The generated text added "among the Claude models" and passed. String equality would have failed it.

**Comment 2: read the verdict tag.** The judge replies inside `<content>` tags, with an `<explanation>` first and then `<is_correct>true</is_correct>` or `<is_correct>false</is_correct>`. The explanation is free prose, so a search for "true" across the whole reply could match the wrong place.

```python
import re

def score(judge_reply):
    match = re.search(r"<is_correct>(true|false)</is_correct>", judge_reply)
    if match is None:
        raise ValueError("no verdict found")
    return match.group(1) == "true"
```

**Comment 3: store the explanation too.** Added detail was not always forgiven. Claude 3.5 Sonnet failed one answer that mixed correct content with unverified claims, and only the explanation text reveals that reason.